**Output quality guidelines and process steps**

Output quality guidelines and process steps are the two main ways to be specific in a prompt for Claude, according to the Claude Academy course Building with the Claude API. Output quality guidelines are a list of qualities that the finished output should have. Process steps are specific steps that Claude is asked to follow. Professional applications often use the two together in one prompt.